**Moving a repository between write and read-only access in a Claude Tag Bundle**

To switch a GitHub repository from write access to read-only access in a Claude Tag Bundle, or the reverse, the request has to carry both lists. A list that the request leaves out stays as it was, one that it includes is replaced, and null or an empty list wipes it. Entries new to a list are accepted only when they are available to the organization. These rules describe the beta API's Update Bundle Repositories endpoint:

```
POST /v1/organizations/claude_tag/bundles/{bundle_id}/repositories
```